**`claude_code.plugin_loaded` (Claude Code OpenTelemetry event)**

`claude_code.plugin_loaded` fires once for each enabled plugin when a Claude Code session starts. Because it is tied to session start, it shows which plugins are active, which makes it the event for building a plugin inventory across a fleet. It complements `claude_code.plugin_installed`, a separate OpenTelemetry event that records the install action itself at the time a plugin finishes installing.